**Decision guide: which playbook side applies?**

The vendor-agreement-review skill belongs to the commercial-legal (Commercial Counsel) plugin in Anthropic's anthropics/claude-for-legal repository. It compares an inbound vendor agreement with the team's playbook, flagging deviations, assessing risk, drafting specific redlines and routing to the right approver. The team's config divides that playbook into two sides, and the skill tells Claude to work out which side the company is on before applying either one.

| Situation | Side | What Claude is told to do |
|---|---|---|
| The counterparty is a vendor or supplier providing goods or services | Purchasing-side | Read `### Purchasing-side playbook` |
| The counterparty is a customer buying your product or service | Sales-side | Read `### Sales-side playbook` |
| It isn't obvious, as with a reseller agreement, a partnership or a revenue share | Unknown | Ask the user |

For unclear cases the skill supplies the question: "Which side is [company] on for this agreement — vendor or customer?"

**Can the check be skipped for a document titled "vendor agreement"?** No. The skill is typically used for purchasing-side contracts, where vendors supply you, but the check still applies. A "vendor agreement" could be your own template, sent to a vendor as part of a reseller arrangement, and that is sales-side.

**How does the reviewer know which side was used?** Claude is to note the side in the output.

**What if the matching side reads `[Not configured]`?** The review cannot proceed. Claude is to stop and tell the user to run this command first:

```
/commercial-legal:cold-start-interview --side <side>
```